Arjun runs a museum's collections database and has wired it to a model through an MCP tool. The readable version of his search results shows twenty artworks and then simply stops, with nothing telling the reader that more matches exist or how to reach them.

In JSON mode, fields such as `has_more` and `next_offset` carry that information. In Markdown mode the tool returns only text, so the text has to say it. The mcp-builder skill's SDK v2 guide in the anthropics/skills repository advises ending paginated Markdown output with an instruction for getting more results. Its example line is:

```
More results: call again with offset=20.
```

Arjun appends a line like this to the Markdown text. The number in it is the offset where the next page starts, the same value a JSON result would report as `next_offset`.